**Q: Our org restricts some models in Claude Code, but I figure that only affects the picker and I can still choose one with `ANTHROPIC_MODEL`. Right?**

No. Claude Code 2.1.187 added org-configured model restrictions to four ways of choosing a model: the model picker, the `--model` flag, the `/model` command, and the `ANTHROPIC_MODEL` environment variable. The environment variable is therefore covered along with the picker. When a restricted model is selected, Claude Code shows a "restricted by your organization's settings" message. If you see that wording, the cause is the model restrictions your organization configured.